The prompt audit (`/claude-api prompt-audit` in Claude Code, which finds text written for a different model) was measured by Anthropic on a support-desk evaluation that migrated from Claude Opus 4.8 to Claude Opus 5. Unaudited, the older prompts cost more per ticket on Claude Opus 5 with accuracy unchanged. Audited, Claude Opus 5 became cheaper than the unaudited version and more accurate, by a margin outside the noise.